`StructuredOutputModel` classes are how the Anthropic PHP SDK provides its structured output helpers for Claude. Not every client in the SDK accepts them. Through at least version 1.22.0, the Amazon Bedrock client (`MantleClient`) and the Microsoft Foundry client (`Foundry\Client`) don't take `StructuredOutputModel` classes, and a raw schema has to be supplied when requesting structured output through either one.